**We handle deals with lots of linked documents, plus a big archive of signed contracts. What does Spellbook offer beyond reviewing one file at a time?**

Two parts of Spellbook cover this. Spellbook Associate makes complex edits across many documents at once, so one changed term ripples correctly through an entire deal. Senior Engineer Jordan Weir noted that scale is the hard part: editing five documents is easy, 20 is harder, and 20 with a thousand other documents in context is harder still. For the archive, Spellbook's library and repository features index a firm's contracts and the questions it always asks of them. A team holding, say, 10,000 signed agreements can then find exactly which ones to re-evaluate when the law changes.